**Decision guide: which Zoom plugin skill fits a transcription request**

The `scribe` skill in the partner-built Zoom plugin (repository anthropics/knowledge-work-plugins) covers Zoom AI Services Scribe, a service that transcribes uploaded or stored media. These questions follow the skill's own scenarios and chaining rules.

**Has a user just uploaded one recording?** Stay with `scribe`. On-demand clip transcription after a single upload is one of its listed scenarios.

**Are there call archives stored in S3?** This also stays with `scribe`, which names batch transcription of stored S3 call archives as a scenario.

**Does an offline compliance or QA workflow need timestamps, channel separation and speaker hints?** The skill names that case as a use for Scribe.

**Are the recordings managed by Zoom?** The skill's scenario is re-transcription after the recordings have been exported to your own storage. For stored Zoom recordings it chains two skills, `rest-api` and `scribe`.

**Is the need a real-time live transcript or live media?** Go to `rtms`. According to the `scribe` skill, Scribe exposes no documented real-time streaming API surface.

**Does webhook verification need hardening?** Chain the `webhooks` skill.

**Does the request span several Zoom products?** The `general` skill handles cross-product routing.